`CLIENT_ASSERTION_FILE` is the environment variable that Anthropic's Python example for Sign in with Claude (a Claude Platform beta) uses to locate the client assertion, the short-lived JWT from an identity provider that authenticates the app to `auth.claude.com`. The variable holds a file path, and the file holds the token. Because the file rotates, the function reads it anew on every call:

```python
import os
from pathlib import Path


def client_assertion() -> str:
    return Path(os.environ["CLIENT_ASSERTION_FILE"]).read_text().strip()
```